A subtitle-editing studio's Claude agent prints a size limit in its startup banner, taking the number from the SDK's agent toolset module rather than hard-coding it. On version 1.x of the `anthropic` Python SDK, the name it relies on is no longer there. The constant called `READ_MAX_BYTES` in 0.x is now `DEFAULT_MAX_FILE_BYTES`, and the old spelling was removed, so code that mentions it breaks. The module path, `anthropic.lib.tools.agent_toolset`, is unchanged.

```python
# 0.x
from anthropic.lib.tools.agent_toolset import READ_MAX_BYTES
print(READ_MAX_BYTES)

# 1.x
from anthropic.lib.tools.agent_toolset import DEFAULT_MAX_FILE_BYTES
print(DEFAULT_MAX_FILE_BYTES)
```

The change is a pure rename. Replace the import and then every other reference to the old name, whether it is imported directly or reached through the module.